**Q: A teammate insists Claude's structured outputs are an Opus-and-Sonnet thing. I'd like to run our raw schema on Haiku, maybe Fable. Who's right?**

You are. Sending a plain JSON schema in `output_config.format`, so that Claude's response follows it, works on three more model families:

- **Haiku:** `claude-haiku-5-5` and `claude-haiku-4-5-20251001`
- **Fable:** `claude-fable-5-2`, `claude-fable-5-1` and `claude-fable-5`
- **Mythos:** `claude-mythos-5-2`, `claude-mythos-5-1`, `claude-mythos-5` and `claude-mythos-preview`

That makes nine supported models outside Opus and Sonnet. Whichever one you choose, prepare the raw schema first: set `additionalProperties` to `false` on every object, remove unsupported features, which return a 400 error, and drop keywords that aren't part of JSON Schema.